**What setting an organization to internal use unlocks**

For a company approved through the Enterprise Frontier Safeguards (beta) application, the internal use setting carries a direct effect on Claude Models on Google Cloud (Anthropic managed) and Claude Platform on AWS. The Verification Portal doesn't ask for it in setup, so the account team or support applies it. From then on, an eligible organization can use supported Covered Models (those requiring data retention) under its existing Legacy zero data retention, which is the data retention exemption.